A product counsel joining a new company notices that one kind of issue appears nowhere in its past launch reviews. She can't tell whether the team considers it harmless or has never run into it. The difference matters for the Product Counsel Plugin (product-legal) in Anthropic's claude-for-legal repository, because its cold-start-interview skill builds a risk calibration table from seed reviews, the ten past launch review docs that Claude reads during setup.

The skill warns Claude not to mistake "we've never blocked this" for "this is fine," since sometimes a team has simply never hit the issue. Claude is told to flag such an item this way:

```
[UNTESTED — this issue hasn't come up in the seed reviews, calibration is a guess]
```

When she sees that marker, she knows the entry is a guess and not a decision the team has made.